# How to populate the prompt cache without generating a reply (beta Claude Messages API)

The Claude Messages API (`POST /v1/messages`) can fill the prompt cache and skip the response. These steps use `max_tokens` and the block form of `content`.

**1. Write the content as blocks.** A message's `content` is either one string or an array of content blocks, each with a `type`. The string is only shorthand for an array with a single `"text"` block, so these two messages are equivalent:

```json
{"role": "user", "content": "Hello, Claude"}
```

```json
{"role": "user", "content": [{"type": "text", "text": "Hello, Claude"}]}
```

The second form gives you a block object to add fields to.

**2. Place a breakpoint.** In the beta API, a text block consists of `type: "text"` and a `text` string that must be at least 1 character long. It also takes optional `citations` and an optional `cache_control`, which creates a cache control breakpoint at that block. Image, document and search result blocks accept `cache_control` as well.

**3. Set `max_tokens` to zero.**

```json
{"max_tokens": 0}
```

Zero is the parameter's minimum, and with that value the request populates the prompt cache and produces no response.

**4. Raise the limit when you want an answer.** For requests that should generate text, set `max_tokens` to the most tokens you want generated before stopping. The model can stop earlier than that number, and each model has its own maximum for the parameter.